# Decision guide: which response fits the user's answer to a tool request?

When Claude asks to use a tool in a Claude Agent SDK application, the `canUseTool` callback (`can_use_tool` in Python) shows the request to the user and returns an allow or deny result. The application has six ways to respond, and what the user wants determines the choice.

| What the user wants | Response | Mechanism |
| - | - | - |
| The call as Claude proposed it | Approve | Allow |
| The call, adjusted first | Approve with changes | Allow with modified input |
| The call, with no prompt for matching calls next time | Approve and remember | Allow and echo a suggested permission rule |
| No call | Reject | Deny and say why |
| A different action | Suggest alternative | Deny with guidance |
| A completely new instruction | Redirect entirely | Streaming input |

**Approve with changes** suits cases where parameters or paths need sanitizing, a constraint should be added, or access should be scoped. The callback edits the input before the tool executes and returns the edited version in the allow result.

**Approve and remember** relies on `suggestions`, an array of ready-made `PermissionUpdate` entries on the callback's third argument. Placing one in `updatedPermissions` (`updated_permissions` in Python) applies it.

**Suggest alternative** is a denial whose message steers Claude. For a `Bash` command that starts with `rm `, the message could be "User doesn't want to delete files. They asked if you could compress them into an archive instead." Claude reads that feedback and decides how to proceed.

**Redirect entirely** is for a full change of direction. The instruction sent through streaming input bypasses the current tool request.